**Q: We've had Claude chat deployed for a while, and now engineers want Claude Code. I assumed Anthropic's CISO webinar was only about chat and admin settings. Is there anything in it on agents?**

There is. Anthropic's on-demand webinar "Enterprise Readiness: A CISO's Guide to Deploying Claude" covers how to secure agentic work on a user's machine. It also covers how to move from chat to Claude Code without losing visibility, which is the step your team is facing.

Organizations expanding from chat into Claude Code and agentic workflows are one of the webinar's two stated audiences, alongside those standing up Claude Enterprise for the first time. Anthropic describes full visibility as covering who uses AI, what data it touches, and what agents can do.